Priya is fixing her first bug in `anthropics/anthropic-sdk-typescript`. Two pieces of code each want to put a value on the same request header, and she needs to know which headers are meant to carry several values at once.

The repository's contributor file, CLAUDE.md, answers this among the rules the Claude SDKs share. Two headers hold a list: `anthropic-beta` and `x-stainless-helper`. In both, the values are joined with commas. For `x-stainless-helper`, the file adds an instruction: merge it through the existing helper. Priya therefore calls the merging code that the SDK already has and does not join the strings herself.

If her fix turns out to need a new header merge rule, the file's testing guidance also applies. A new rule needs a case in `tests/buildHeaders.test.ts` for each `HeadersLike` shape.